# Specification: a small HTTP wrapper for Claude Models on Google Cloud (Anthropic managed)

This wrapper sends Claude API calls to Claude Models on Google Cloud (Anthropic managed) without an SDK. It accepts a Claude API path such as `/v1/messages`, plus a project ID and a workspace ID.

**R1. Choose the prefix from the path.** When the path is under `/v1/organizations/`, `/v1/user_profiles` or `/v1/compliance/`, the wrapper must use the prefix that omits the workspace:

```text
https://claude.googleapis.com/v1/projects/{project}/locations/global/claudeOrganization/invoke
```

Other Claude API endpoints take the workspace prefix:

```text
https://claude.googleapis.com/v1/projects/{project}/locations/global/workspaces/{workspace}/invoke
```

**R2. Join the prefix and the path.** The Claude API path follows `/invoke` unchanged, keeping its own `/v1`. A Messages API call therefore has `/v1` twice:

```text
https://claude.googleapis.com/v1/projects/my-project-id/locations/global/workspaces/wrkspc_01AbCdEf23GhIj/invoke/v1/messages
```

**R3. Authenticate with a Google access token.** Every request carries `Authorization: Bearer` followed by the token. The wrapper must drop any `x-api-key` header that a caller supplies.

**R4. Keep the workspace out of the headers.** The URL from R1 already names the workspace, so `anthropic-workspace-id` must not be sent.

**R5. Obtain tokens on demand.** The token comes from Application Default Credentials (ADC), Google's mechanism for locating credentials in the environment. Where the gcloud CLI is installed, this command prints one:

```bash
gcloud auth application-default print-access-token
```

These tokens are short-lived. The wrapper generates a new one when it needs it and does not write it to a configuration file or database.

**Acceptance tests.** A call with `/v1/messages` produces the URL in R2. A call under `/v1/user_profiles` produces a URL containing `claudeOrganization`. No outgoing request contains either forbidden header.